The chat panel in a furniture store's website stutters on long answers. Profiling shows the page being updated for every fragment of text that arrives from Claude.

The cause is the granularity of a Claude API stream: a `content_block_delta` event fires for each token or chunk, so rendering on every event means a great many DOM updates. For web UIs, consider buffering a few tokens before rendering. With the Anthropic TypeScript SDK, where `.on("text", ...)` delivers each delta string, that can look like this:

```typescript
let buffer: string[] = [];
const flush = () => {
  panel.append(buffer.join(""));
  buffer = [];
};

stream.on("text", (delta) => {
  buffer.push(delta);
  if (buffer.length >= 5) flush();
});

await stream.finalMessage();
flush();
```

Here `panel` is the store's own DOM element, and five is this developer's choice of batch size. The last `flush()` renders whatever remains after the stream ends.